**Google Cloud, Anthropic managed: what's the URL and auth for stopping a work item in a self-hosted environment?**

The beta Stop Work endpoint sits under `claude.googleapis.com`, behind a prefix that names your project and workspace, and it authenticates with a gcloud access token:

```bash
curl https://claude.googleapis.com/v1/projects/$ANTHROPIC_GOOGLE_CLOUD_PROJECT/locations/global/workspaces/$ANTHROPIC_GOOGLE_CLOUD_WORKSPACE_ID/invoke/v1/environments/$ENVIRONMENT_ID/work/$WORK_ID/stop \
    -H 'Content-Type: application/json' \
    -H 'anthropic-version: 2026-10-21' \
    -H 'anthropic-beta: managed-agents-2026-04-01' \
    -H "Authorization: Bearer $(gcloud auth application-default print-access-token)" \
    -d '{}'
```

Everything after `/invoke` is the same path that the Claude API uses, `/v1/environments/$ENVIRONMENT_ID/work/$WORK_ID/stop`. The location segment is `global`, and the workspace ID goes in the URL. The bearer token is the output of `gcloud auth application-default print-access-token`. With the empty body, `force` stays `false` and the shutdown is graceful.